Moving an application between cloud providers does not change which declined Claude requests are billed, because one set of rules applies everywhere. Its status is stable on Claude Models on Google Cloud, in both the Google managed and the Anthropic managed form. It is also stable on Amazon Bedrock, including bedrock-runtime, on Claude Platform on AWS, on Microsoft Foundry and on the Claude API itself. The rule set is refusals and fallback pricing, which also covers what a retry on another model adds.